Missing data that goes unmentioned can read as good news, while a gap that is named tells the owner something. That is why a failed connector, meaning a broken pull from a linked business tool, neither stops the weekly growth briefing nor disappears from it. Under the marketing-monday skill in Anthropic's Small Business plugin, Claude is instructed to record the failure in the sources line of the brief and then keep going.